# Before and after: a project-planning assistant leaves Claude Opus 4.5

An example assistant drafts work plans for a renovation crew through the Messages API. Here is what changes when it moves to Claude Opus 5.6.

**Beta headers.** Before, each request carried `effort-2025-11-24`, `interleaved-thinking-2025-05-14`, and `fine-grained-tool-streaming-2025-05-14`. After, the first two are gone. The third is replaced by `eager_input_streaming: true` on the user-defined tool that needs fine-grained streaming, which here is the one that saves a plan.

**SDK method.** With those headers removed, the planning request relies on no beta feature. For code from Claude Opus 4.5 or Claude Opus 4.1, that is the signal to send the request with the SDK's standard Messages method.

**Effort.** The team does not assume that its old level still fits, because one effort level does not produce the same amount of thinking on every model. It begins at `medium`, runs its own planning tasks at several levels, and weighs quality against cost and latency.

**Time estimates.** Claude Opus 5.6 usually estimates durations on the assumption that it will do the job itself. People do this work, so the prompt now states it:

```text
A crew of four people will carry out every task in this plan. Estimate time for them.
```

**Other prompt checks.** Measured against Claude Opus 5.5, Claude Opus 5.6 writes more concisely, can read more on research tasks, and can begin calling tools before it has stated a plan. Prompts can steer these behaviors. The crew lead wants to see an outline first, so the prompt asks for the plan ahead of any tool call.